**Is Claude Sonnet 4.5 going away? When?**

Yes. Anthropic's changelog entry of September 30, 2026 marked Claude Sonnet 4.5 as deprecated and set its retirement on the Claude API for November 30, 2026. The two dates mean different things. September 30 is the date of the deprecation announcement, and November 30 is the day the model retires on the Claude API, which leaves about two months between them. The entry applies to API accounts, and Anthropic said in it that applications still calling the model must change before the retirement date to keep working.